A few words are safer than silence when closing out a slow job on the Claude Messages API. If the job's last lines went to Claude in a block marked `"status": "running"`, there is nothing new to send, and the API permits a `completed` result that has no `content`. Claude might react to that by calling `wait`, its tool for pausing until a result arrives, in expectation of more output. With async tools, end such a call with a final result whose `content` is brief, such as `Job 12 has finished.`